# The Geometry of a Strip Profile Slide

A strip profile is a dense company profile used in investment banking pitch books, deal materials and client presentations. The fsi-strip-profile skill, part of the investment-banking plugin in Anthropic's anthropics/financial-services GitHub repository, fixes the dimensions of its first page in advance.

The canvas comes first. The skill marks the slide setup as critical and requires a 4:3 aspect ratio, which it describes as the standard investment banking pitch book format. Slides are built with PptxGenJS, where the ratio is set like this:

```javascript
const pptx = new pptxgen();
pptx.layout = 'LAYOUT_4x3';  // 10" wide × 7.5" tall - MUST USE THIS
```

PptxGenJS measures positions in inches. The x value is the horizontal distance from the left edge, running from 0 to 10, and the y value is the vertical distance from the top edge, running from 0 to 7.5. Content has to stay within those bounds, with a 0.3-inch margin left on all sides.

The title occupies a strip near the top, at x=0.3, y=0.2, with a width of 9.4 and a height of 0.35. It takes the form "Company Name (Ticker)", as in `Tesla, Inc. (TSLA)`. Beneath it, four quadrants fill the space from y=0.6 to y=7.2. All four are 4.7 inches wide; the left column begins at x=0.3 and the right column at x=5.0. The upper pair starts at y=0.6 with a height of 3.0 inches, and the lower pair starts at y=3.7 with a height of 3.5 inches.

The skill sets a standard for the finished page: it must pass a "30-second comprehension test" for a busy executive.